A solutions architect has to explain to a new teammate how a notification from Zoom ends up causing a call back to Zoom, and where the team's own code belongs along the way.

The partner-built Zoom plugin for Claude lays out this path in its "Rivet Event-Driven API Orchestrator" guide, which covers Node.js backends built with Rivet:

```text
Zoom Events -> Rivet webEventConsumer -> business logic -> Rivet endpoints.* -> Zoom APIs
```

Zoom Events come first and pass to Rivet's `webEventConsumer`. The business logic, which is the team's own code, comes next. From there the flow goes through Rivet's `endpoints.*`, the typed endpoint wrappers, and ends at the Zoom APIs. The architect can tell the teammate that their code sits in the middle, with Rivet on the incoming side and Rivet again on the outgoing side.